The Trello connector on Claude can capture new ideas and organize them into an actionable plan. Its listing in the Claude marketplace illustrates this use with the prompt "Create a Trello board for the Italy travel plan we just discussed." In that example, a plan that the user and Claude talked through earlier in the conversation becomes a new board in Trello.